**Question.** For a terminal demo I want to show Claude's tool input being typed out live, then print the finished input underneath. Do I need two streams for that? Anthropic Ruby SDK.

**Answer.** One new stream created with `tools:` covers both steps. First iterate the events and print each fragment, then read the parsed input from the accumulated message:

```ruby
# stream: a new stream from client.messages.stream, created with tools:
stream.each do |event|
  print(event.partial_json) if event.is_a?(Anthropic::Streaming::InputJsonEvent)
end

stream.accumulated_message.content.each { |block| puts block.input if block.type == :tool_use }
```

`stream.each` yields raw events plus helper events, so the `Anthropic::Streaming::InputJsonEvent` check isolates the input fragments in `partial_json`. The last line walks the message's content blocks and prints `block.input`, already parsed, for each `:tool_use` block.